**Checking a Claude Code setup and trimming `CLAUDE.md`**

When a checked-in `CLAUDE.md` file holds material Claude could work out from the codebase itself, Claude Code can propose cutting it. That check arrived on July 9, 2026 in version 2.1.206. It joined a command that version 2.1.205, on July 8, 2026, had turned into a complete setup checkup that finds and repairs issues. The command is `/doctor`, which can also be run as `/checkup`.